**Q: I keep seeing "Claude Cowork" mentioned. Does it actually touch my files, or does it just give me text to copy and paste?**

It works on the files themselves. Claude Cowork is Claude working directly with your files, folders, and apps. Claude reads them, edits them, and produces real outputs. If you have a folder of documents that needs to become a finished report, you describe that job, and Claude reads the material and produces the deliverable instead of telling you how you might do it. Because Cowork acts on your behalf in this way, you should review its plans and its outputs as it works.